An annotated excerpt can stand in for a full historical document on a below-level worksheet, on one condition: the core analytical task has to remain fully intact. Apart from that kind of complexity adjustment for the Below tier, every tier works from the same primary source or sources by default. This guidance belongs to rule R6, "Invisible modifications," which Claude follows from the social studies reference of Anthropic's `k12-lesson-differentiation` skill for Claude for Teachers.